The proposal-builder skill, part of Anthropic's small-business plugin, has Claude compare each price derived from past jobs with the owner's rate card when one exists. If the two are more than about 15% apart, Claude is told to say so and to explain which price it used and why. The skill gives its reason this way: "A silent discrepancy is how a shop ends up with two different prices in the market."